**`office_agent.*` counters and their span events**

`office_agent.*` is the counter namespace of Office agents, and it routes to Anthropic only: metrics aren't sent to custom OpenTelemetry collectors. Every internal product counter also records a span event, a timestamped marker, with the same name on the currently active span. The trace data therefore contains the equivalent of the metrics stream. This applies to Claude Enterprise organizations and to direct-provider deployments on Amazon Bedrock, Google Vertex AI or a gateway that export to their own collector.